**SDK toolsets: who supplies what**

The SDK toolsets for browser and computer use split the work between you and Anthropic's SDK. You provide a driver, either one from a partner or one that you write in Python or TypeScript. The SDK runs the loop and applies the checks that you configure. For the browser use tool (`browser_toolset_20260801`), the toolset class ships in the Python and TypeScript SDKs and is in beta.